# Connector requesters and connector request blocks in the Anthropic TypeScript SDK

Two beta resources under `client.beta.organization` in the Anthropic TypeScript SDK share one identifier, the directory connector ID. It is written `directoryConnectorID` in method signatures and `{directory_connector_id}` in URL paths.

## Who asked for a connector

The requesters of a connector request form a sub-resource of that request. `client.beta.organization.connectorRequests.requesters.list(directoryConnectorID, { ...params })` sends GET /v1/organizations/connector_requests/{directory_connector_id}/requesters, and the result is a `BetaConnectorRequestRequestersPageCursor`. Listing is the one operation that `requesters` offers.

## Blocks

Connector request blocks are a sibling resource with their own path, /v1/organizations/connector_request_blocks. The resource `client.beta.organization.connectorRequestBlocks` has four methods.

| Method | Request | Return type |
|---|---|---|
| `list({ ...params })` | GET /v1/organizations/connector_request_blocks | `BetaConnectorRequestBlocksPageCursor` |
| `retrieve(directoryConnectorID, { ...params })` | GET /v1/organizations/connector_request_blocks/{directory_connector_id} | `BetaConnectorRequestBlock` |
| `set(directoryConnectorID, { ...params })` | POST /v1/organizations/connector_request_blocks/{directory_connector_id} | `BetaConnectorRequestBlock` |
| `delete(directoryConnectorID, { ...params })` | DELETE /v1/organizations/connector_request_blocks/{directory_connector_id} | `BetaDeletedConnectorRequestBlock` |

The write method is named `set`, and there is no `create` or `update` on this resource. Reading a block and setting a block yield the same type, while deleting one yields the separate `BetaDeletedConnectorRequestBlock`. Only `list` is called without a directory connector ID, because it addresses the collection rather than one block.

A script that already holds a `directoryConnectorID` can pass that value to `requesters.list` to see the requesters and then to `connectorRequestBlocks.retrieve`, `set` or `delete` to work with the block for the same connector. All five methods are beta, which shows in the `client.beta` namespace and in the `Beta` prefix on each return type.